**We switched off all of Claude Desktop's telemetry on our Windows machines, so nothing from a crash can leave the device, correct?**

That isn't correct. Turning off telemetry in Claude Desktop on third-party (3P) doesn't stop Windows from running its own crash reporting. When the app stops responding or crashes, Windows Error Reporting can make its own dump of the app's memory, and that dump can hold conversation text or a credential.

On a device where Windows sends optional diagnostic data, Windows can upload the dump to Microsoft, even with Claude Desktop's telemetry turned off. To address this, exclude `claude.exe` from Windows Error Reporting with the `ExcludedApplications` registry value. The exclusion doesn't cover helper programs that have other file names.